**Once adaptive thinking is on, is Claude's reasoning a black box? I've run plenty of LLM workloads, and I want to inspect it and know how many tokens it consumes.**

It isn't closed off to you. With adaptive thinking on the Claude API, the reasoning is carried in thinking blocks, and a developer can do three things with it. You can read Claude's reasoning from those thinking blocks. You can stream the reasoning. You can also count the tokens that the reasoning takes, which answers your consumption question. The Claude cookbook recipe "Work with thinking blocks" covers all three tasks together with the use of adaptive thinking itself, so it is a suitable starting point for inspection and token accounting.